The choice of endpoint type in Claude in Amazon Bedrock trades price and availability against control over location. Dynamic routing across every available region maximizes availability and adds no premium, and that is the global endpoint. Resolving to a single specified AWS region, for data-residency requirements, adds a 10 percent pricing premium over global, and that is the regional endpoint.